When you know a person's email address and want to change their role in a Claude Enterprise (claude.ai) organization, the Admin API lets you find them first and then act on their user ID. The lookup, like listing all members, goes to `GET /v1/organizations/users`. Reading, updating the role and removing the member each use a different method on the per-member path:

```
GET    /v1/organizations/users/{user_id}
POST   /v1/organizations/users/{user_id}
DELETE /v1/organizations/users/{user_id}
```